**Default spend limit in Claude Tag**

The **Default spend limit** is a Claude Tag setting at `claude.ai/admin-settings/usage/claude-tag`. It applies to each Slack channel that has no limit of its own, and it also caps one-to-one DMs from workspace members who haven't connected a Claude account. Those DMs normally stop at $50 of usage per member. When the Default spend limit is below $50, each member's DMs stop at the default amount instead. When it's 0, none of these DMs bill to your organization.